**`jsonRpcCode`, `jsonRpcData`, `oauthError` and `oauthErrorDescription`**

These four fields appear in some of the JSON error envelopes that the MCP Inspector CLI writes to stderr on failure, lifting structured values out of `message` so that a script can branch on them. An envelope whose `code` is `server_error` carries the MCP server's `jsonRpcCode`, plus `jsonRpcData` when the server sent it. An envelope whose `code` is `oauth_error` carries the authorization server's `oauthError` and `oauthErrorDescription`.